**Questions and answers about `trial_checklist_condense.md`**

*Where does this prompt live, and what does it do?*
It sits at `clinical-trial-forecast/prompts/trial_checklist_condense.md` in the anthropics/life-sciences GitHub repository and belongs to the Clinical Trial Forecast skill, which runs in Claude Science. It directs Claude to turn the item-level analysis of one trial into an analysis document and a trial card.

*Is it written for a particular trial or disease?*
No. The prompt is a template whose placeholders take the report kind, the indication, the report goal, the NCT id and the worker group titles.

*What does a trial card contain?*
A card identifies the trial by NCT id, acronym, asset with its mechanism, and sponsor. It continues with phase/status, N, design (comparator and background therapy), population, and the primary endpoint at its timepoint. Headline results per arm or the expected readout come next, followed by whether the primary endpoint was met, the sites and countries, data-quality and estimand notes, and finally why the trial matters for the report goal.

*In what form are per-arm results given?*
The card reports them as responder n/N or as mean±SD, together with the placebo-adjusted difference and its confidence interval. The format offers the expected readout as the alternative entry.

*How does the analysis document finish?*
After its worker group sections, the document, returned as `analysis_markdown`, has a "Key facts" section of 8-15 one-line cited facts, then "Gaps and paper requests", and last "Adjacent findings".